Someone at a bike-rental company left an administrative Claude credential in the deployment settings with no label. The company has one organization for experiments and another for the live booking assistant, and the on-call developer can't tell which one the credential opens.

The Admin API answers this directly. Its `/v1/organizations/me` endpoint returns the organization that the calling credential belongs to. In the Python SDK, with the unlabeled credential set in the environment, the call is:

```python
import anthropic

client = anthropic.Anthropic()

organization = client.organization.retrieve()

print(f"id: {organization.id}")
print(f"name: {organization.name}")
```

The response has this shape:

```json
{
  "id": "12345678-1234-5678-1234-567812345678",
  "type": "organization",
  "name": "Organization Name"
}
```

The `name` and `id` tell her which of the two organizations she is dealing with. The endpoint works for Claude Console organizations and for Claude Enterprise organizations.